Two event types appear in the Anthropic Terraform provider's documented example of an organization webhook endpoint: one for an enforcement action being opened and one for it being resolved. Both are listed in `enabled_events`, next to a sample `name` and a placeholder HTTPS `url`:

```terraform
enabled_events = [
  "user_profile.enforcement_action_opened",
  "user_profile.enforcement_action_resolved",
]
url  = "https://example.com/anthropic-webhooks"
name = "Enforcement actions"
```

These lines form the body of the example's `anthropic_beta_organization_webhook` resource block.